Before any link goes out to a customer, a platform running a non-promptable offering has to check which of its customers it can serve with Enterprise Frontier Safeguards (EFS). This belongs to the Claude Platform path where customers apply directly to Anthropic. Throughout that path, up to its final step, the platform handles the applicant's traffic as that of a customer without EFS.